**After the weather tool returns**

Claude asks for a forecast with a `tool_use` block, and the application runs the lookup. A stateless client would now append Claude's response, add the result and send it all. When the Messages API is already holding the conversation, that response is on the server, and starting the next request with it returns an error. The request normally opens with a `user` message containing the matching `tool_result` blocks, or, in plain chat, the next user turn. This is how continue requests work in message threads, a beta feature.